**Q: If I have `ANTHROPIC_API_KEY` exported and I've also signed in through Anthropic's `ant` CLI, which credential wins? I figured the more recent one would.**

Order doesn't decide it; the environment variable takes priority. After `ant auth login`, the Claude SDK and the `ant` CLI use your signed-in credentials automatically only while `ANTHROPIC_API_KEY` is not set. When the variable is set, both tools read the key from it, even if you signed in afterward.

This matters if you picked a particular organization and workspace during sign-in and expect your Claude API calls to use those credentials. To rely on the sign-in, run your code in an environment where `ANTHROPIC_API_KEY` is not set. To use the key, leave the variable in place.